HIPAA readiness, when enabled for an organization, makes async tools on the Claude Messages API unavailable. The API returns a 400 error for a request that has the wait tool (`wait_20261101`), a running result (a `tool_result` with `status: "running"`), or a late result (any result for a call after its first one). Any one of these is enough to cause the error, even on a model that otherwise supports async tools.